While spot-checking a closing price in an earnings preview, a fact-checker wants to know which query returned it. The CSV files written by the `earnings-preview-single` skill, in the S&P Global plugin of anthropics/financial-services, carry a `source` column for this. It records the exact MCP (Model Context Protocol) function call that produced the data. Sample rows from `prices.csv`:

```
ticker,date,close,source
D,2025-02-19,55.67,get_prices_from_identifiers(identifier='D',periodicity='day')
D,2025-02-20,55.82,get_prices_from_identifiers(identifier='D',periodicity='day')
DUK,2025-02-19,111.79,get_prices_from_identifiers(identifier='DUK',periodicity='day')
```

The value is identical for all rows from a single call, yet the skill has Claude write it on every row so that it is always available. Order is also specified: the subject company's prices are written first, followed by each competitor's as they are fetched.